**MCP authorization specification versions in Claude's OAuth client**

Claude's OAuth client, which handles user sign-in to Model Context Protocol (MCP) servers, follows three dated versions of the MCP authorization specification: 2025-03-26, 2025-06-18, and 2025-11-25. A developer whose MCP server uses OAuth 2.0 should check the server's specification version against this list. Claude's client also differs from the generic MCP specification in a few places.